The main server at a print shop network is back on its previous signing authority after an aborted change, and the developer wants the newer entry gone. Nobody has checked the second machine.

On a Claude Enterprise MCP tunnel, going back to the old certificate authority (CA) can leave a proxy, including one on an added host, still serving a certificate from the new CA. Revoking the new CA then makes requests fail immediately there.

Two routes handle this. One is to put the new CA's fingerprint on the list of CAs in use, so the Owner leaves it alone when comparing against **Certificates**. The other is to finish the return to the old CA on each host first. Lacking a record of the fingerprint, revoke nothing and contact your Anthropic account team. Research preview tunnels need release 3.0.0 or later.